**Quick check: under the Pitch Agent's pitch-deck guidance, new tables and images go through python-pptx, right?**

Right. The PowerPoint XML Reference of the pitch-deck skill in anthropics/financial-services assigns these jobs to the python-pptx library:

- creating new tables, because python-pptx handles cell structure and relationships automatically
- adding text boxes
- inserting images
- most shape creation
- any operation for which python-pptx provides an API

The last item sets the general rule. If python-pptx has an API for the change you want to make to a slide, the reference has you call that API and not write the PowerPoint XML by hand.